**Q: I'm building an internal report on how our organization uses chat projects. Can Anthropic's analytics API give me activity for each project separately, or is it only one total for the whole organization?**

It can break activity down by project. Anthropic's organization analytics API has an endpoint named Get Chat Project Usage, listed under Apps in the API reference:

```
GET /v1/organizations/analytics/apps/chat/projects
```

The endpoint returns per-project activity for a given day, so each request concerns one day and the results are reported project by project. Its results use cursor-based pagination, which means that they come back in pages and a cursor marks where the next page begins. To collect a full day's project activity for your report, follow the cursor through the pages.